Automatic caching of server tool results is a behavior of Claude's prompt caching that shows up in usage reporting. When a request uses a server tool such as web search, the tool's results are cached without the application asking for it. The response can then show a count in `ephemeral_5m_input_tokens`, the field inside `usage.cache_creation` for tokens written to the 5-minute cache, even though you requested no such write.